Months after setting up its Claude storage bucket, a travel-planning startup re-runs Terraform with a different Anthropic organization id, and the apply halts with an explanation. Someone proposes forcing it through.

That would break things. The Enterprise Frontier Safeguards (EFS) bucket Terraform file builds 20 characters of each IAM role name from `organization_id`, `user_profile_id` and `bucket_name`. A change to either id therefore stops the apply. Forcing the change replaces the roles, and once "Test setup" has passed in the Claude Console, Anthropic can then no longer reach the bucket.

A repeat apply uses the original region and the original values. Just two variables may differ: `review_expiry_days`, the lifetime of review files, and `transcripts_expiry_days`, the lifetime of transcripts, which changes only if Anthropic gives another number. The team restores the id it first used and applies again.